**`skill_id` in Get Skill Version**

`skill_id` is a string path parameter of Get Skill Version, an endpoint in the Claude API's beta Skills API. It is the unique identifier of the skill whose version is being retrieved, and it fills the first placeholder in `GET /v1/skills/{skill_id}/versions/{version}`. An example value is `skill_01JAbcdefghijklmnopqrstuvw`. Both the format and the length of these IDs may change over time.